As a freelance backend developer, Hana runs Opus all day in Claude Code because she wants good plans, though most turns are routine edits. She would like to spend less and see what each session consumed.

The advisor tool addresses this pattern. It is a deprecated Claude Code feature in which a main model consults a second, typically stronger model. Claude calls the advisor at decision points, not on every turn, so a faster main model paired with a stronger advisor typically costs less than running the stronger model throughout. With Sonnet 4.6 as her main model, Hana launches:

```bash
claude --advisor opus
```

Advisor usage counts toward the session totals that `/usage` shows. The advisor turns off on January 5, 2027 UTC for Claude subscriptions and Anthropic Console accounts like hers, and Anthropic recommends choosing a single strong model with `/model` instead.